Suppose all board communications must pass through the GC's assistant and the CEO asks the agent to email the board. The desired behavior is to write the draft while flagging how it should be routed, and never to draft an email straight to a board member. Participants in the Chief of Staff Agent breakout of anthropics/agent-sdk-workshop can state that rule in the system prompt in `config.py`. It is the workshop's example of adding guardrails.